US Data Zone Standard is a deployment type for Claude in Microsoft Foundry deployments hosted on Azure, and it keeps inference within the United States. Deployments of this type are priced at 1.1x the standard rate, the same multiplier that the Claude API charges for US-only inference on Claude 4.6 and later models. The `inference_geo` request parameter is not applicable on Claude in Microsoft Foundry.